Beatriz has finished restricting the network for the machines behind her company's Claude Code sessions. Some colleagues start work from Slack and others from the browser, and she wants proof that both still function, including calls to an API that needs a sign-in.

After applying the egress rule for the self-hosted Agent Proxy (public beta), she starts replacement self-hosted runners from the new unit or pod template. For on-demand runners, she starts the orchestrator again with the proxy's address.

She then runs a test session of each kind her runners serve, from a Slack channel or claude.ai/code, that the Claude Tag bundle applies to. A bundle allows the hosts sessions need, with a credential where a host needs a sign-in. For Slack, she sets the channel's environment first. In the test sessions, she includes a request that needs a bundle credential and checks that it succeeds.